# Worked example: updating a bootstrap configuration for Claude Desktop

An administrator serves Claude Desktop configuration from a bootstrap URL, the address from which the app fetches remote settings. When v1.40609.0 shipped on 2026-08-27, she went through the served file.

She first added the release's two new keys, `sshHostAllowlist` (Beta, `string[]`) and the boolean `disableConfigDeprecationWarnings`, which hides configuration deprecation warnings:

```json
{
  "codeSurface": { "sshHostAllowlist": ["<string>"] },
  "appearance": { "disableConfigDeprecationWarnings": true }
}
```

Nothing further was needed for v1.40609.1 (2026-08-30), which made no configuration changes.

Her `relaunchEnforcementHours` integer belonged in the served file at `bootstrap.relaunchEnforcementHours`, because v1.40609.0 ignored it, with a warning, in a local file or device management. She had to move it again for v1.46388.1 (2026-09-04), which read `lifecycle.relaunchEnforcementHours` instead and also accepted the key from device management.

A check against the published bootstrap JSON schema then failed on `authorityHost` in the Microsoft 365 entry of `managedMcpServers`. The app kept mapping that field to `azureCloud` until October 7, 2026, after which the entry is rejected and the connector is unavailable until rewritten. For her GCC High tenant she wrote `azureCloud: "us-gov-high"`.

The file also delivered `inferenceVertexProjectId` and `inferenceVertexWorkforceUserProject`. Her URL was set by device management, so users saw no prompt, and `trustBootstrapDelivery: true` has the same effect. A user-configured URL would have required consent (`consentRequired`). She confirmed that both values matched `^[a-z0-9][a-z0-9.:-]*$`.

Last, she converted header-style keys to objects like `{"Name": "value"}`. For `otlpHeaders`, `otlpResourceAttributes`, `inferenceCustomHeaders` and `bootstrapHeaders`, a `"Name=value,…"` string or `["Name: value", …]` list is malformed after the October 7 cut-off, and the headers or attributes are not sent.